In-place upgrade is unavailable for a Claude Enterprise MCP tunnel whose page carries the banner "This is a beta tunnel". Such a tunnel runs Helm chart 2 or earlier, or the research preview's Docker Compose file. The path forward is a new tunnel, with the old one kept working until the replacement. Never change the chart on the old install: with Argo CD or `helm template`, nothing stops chart 3 from replacing that install.